The Anthropic account team has a confirming role for some companies that want to offer Enterprise Frontier Safeguards (EFS) to customers on Claude Platform. When the organization has EFS only for its own use, or once had it that way, the team needs to confirm that the company can offer EFS to customers before setup continues. A company with no account team turns to the Anthropic sales team (claude.com/contact-sales).